**Briefing: self-hosted environments for Claude Code enter public beta**

Anthropic announced on August 6, 2026 that self-hosted environments for Claude Code were in public beta. A self-hosted environment lets an organization run Claude Code sessions on its own infrastructure rather than on infrastructure that Anthropic hosts.

**What the feature does.** A session can be started from the web, mobile, desktop or a routine. With a self-hosted environment, that session runs inside the organization's network, where it sits next to the organization's internal services, toolchains and security controls.

**Who can use it.** At the time of the announcement, the public beta was open to organizations on Claude Team and Enterprise plans. The feature is off by default, and it is not available for organizations using ZDR.

**Anthropic's advice on adoption.** The company does not present self-hosting as the usual choice. For most enterprises it strongly recommends the hosted offering, citing operational simplicity: there is no infrastructure to run or maintain. Self-hosted environments are intended for teams whose network, tooling or compliance requirements call for keeping agent execution on infrastructure they control. Anthropic tells teams taking this route to plan on staffing engineering to own both the setup and the ongoing maintenance.